A guessed number placed in a scoring table looks the same as a real score, and it goes through weighting and ranking just as a real score would. That risk shapes how a blank cell in a trade-study matrix is handled: the blank counts as missing information and is not read as zero, nothing is imputed, and the report names the design option and the criterion that lack a score. Claude gets this instruction from trade-study-report, a skill in Anthropic's Claude for Manufacturing plugin.